"Deferred Features" is an appendix of SEP-2640, the Model Context Protocol (MCP) Skills Extension created on 2026-04-23. It records features that appeared in earlier revisions of the proposal and were removed before review concluded. Nothing in the appendix is part of the extension, which serves Agent Skills as MCP resources. Every entry is kept together with the objections that removed it, so a future proposal to reintroduce the feature can begin from those objections rather than rediscover them.